**Cutting off an answer while a command is mid-flight**

An agent on Claude Managed Agents (beta) is partway through a tool call when you decide it must stop. The model's response can be ended at once, but that tool call may still finish, and nothing done or sent beforehand is reversed. Workflow runs are unaffected, and one of them can hold the session in `running`. Otherwise the session drops to `idle` and picks up again when you next send a message. The event with this behavior is `user.interrupt`.